The newest Opus-class model is the one taken for a founder's agent, and the pick is made at launch time. Once chosen, the model appears under its full slug, the complete identifier string, for the rest of the build. Anthropic's launch-your-agent skill, which turns a founder interview into a Claude Managed Agents configuration, sets this rule in its Stage step.